**Quick check: the Zoom RTMS signature is an HMAC-SHA256 keyed with my client secret, output as hex?**

Correct, at least as the low-level RTMS connection example in the Zoom plugin (Anthropic's knowledge-work-plugins repository) computes it. The key is the `ZOOM_CLIENT_SECRET` environment variable, and the signed string joins three values with commas: the client ID, the meeting UUID or Video SDK session ID (`idValue`), and the stream ID.

```javascript
const signature = crypto
  .createHmac('sha256', process.env.ZOOM_CLIENT_SECRET)
  .update(`${process.env.ZOOM_CLIENT_ID},${idValue},${rtms_stream_id}`)
  .digest('hex');
```

The client ID comes from the `ZOOM_CLIENT_ID` environment variable, and `rtms_stream_id` comes from the webhook payload.